Traces of tool calls in a self-hosted Claude Managed Agents environment don't come from the Claude API, which produces no OpenTelemetry tool spans for anything your sandbox executes. That job belongs to the environment worker in the Python, TypeScript and Go SDKs, and the spans originate inside the worker's process. To find them in your tracing backend, look under the parent span that each work item gets, named `anthropic.environment.work`.